The Fallback models reference on Claude Platform deals with the models that can step in once Claude has refused a request. It gives two pieces of information. One is which models can take over a refused request. The other is what to change in the request when such a model takes over. A developer uses the first to pick a fallback model and the second to prepare the Claude API request for it.